**`language` and `respectGitignore` settings**

`language` and `respectGitignore` are two settings from Claude Code 2.1.0, released on January 7, 2026. The `language` setting configures the language Claude responds in. Support for `respectGitignore` in `settings.json` gave per-project control over how the @-mention file picker behaves. An example value for the response language is Japanese:

```
language: "japanese"
```